Showing reviewers the effect of a change to Claude API resource files, before merge and without side effects, calls for a command that leaves both the live resources and the `claude-lock.json` lockfile untouched. In the `ant` CLI that command is `ant apply` with `--dry-run` and the project directory:

```bash
ant apply --dry-run .
```

Someone has to read the printed plan, because a plan that is blocked and a plan that can be applied both finish with exit code 0.